The beta header value `managed-agents-2026-04-01` is the one that applies when a developer wants to register end users' third-party credentials for agent sessions. That capability can be used in beta through the Claude API, in beta through Claude Platform on AWS, and in beta through Claude Models on Google Cloud (Anthropic managed). Its name is vaults, and it belongs to Claude Managed Agents.